**First certificate task in a manual MCP tunnel install**

Something has to sign the server certificate, so a manual install of MCP tunnels on Claude Platform (research preview) builds a certificate authority (CA) first. After `mkdir -p mcp-tunnel/{data,config}` and `cd mcp-tunnel`, you produce `data/ca.key` and `data/ca.crt` with an RSA 2048 key, `-days 3650` and the subject `/CN=mcp-tunnel-ca`. To meet the certificate requirements whatever defaults the distro's `openssl.cnf` holds, these options are passed directly:

```bash
-addext "basicConstraints=critical,CA:TRUE" \
-addext "keyUsage=critical,keyCertSign,cRLSign" \
-addext "subjectKeyIdentifier=hash"
```

The command that takes them and self-signs the CA is `openssl req -x509`.